# Decision guide: finding a sample of a payer's claims

`LOAD-CLAIMS.md`, the onboarding guide of the fraud-detection skill in anthropics/healthcare, starts by locating the payer's adjudicated claims. Its rule for Claude is "never dead-end", since users often don't know the technical shape of their own data. Each answer should lead toward a connection string or file path that can be sampled, or toward the person who can supply one. Discovery ends once about 100 rows are visible. The first question is: *"Where do your adjudicated claims live — a database I can connect to, files you can drop somewhere, or a system name?"*

**If the answer is a database** (Postgres, Snowflake, SQL Server, BigQuery, Oracle), Claude asks for a read-only connection string or `psql`/`sqlcmd` credentials. DuckDB has native scanners for most of these:

```
duckdb -c "ATTACH '<conn>' AS src; DESCRIBE; SELECT * FROM src.<t> LIMIT 100"
```

**If it is a warehouse or lake**, that is also a SQL endpoint. Claude asks whether it is Snowflake, Databricks, Redshift or BigQuery and requests a read role. Parquet on S3 or GCS is sampled directly:

```
duckdb -c "SELECT * FROM read_parquet('s3://…/*.parquet') LIMIT 100"
```

**If it is CSV or Parquet extracts**, Claude asks where they land and runs `duckdb -c "DESCRIBE SELECT * FROM read_csv_auto('<glob>')"`.

**If it is a product name** (Facets, QNXT, HealthEdge/HealthRules, Epic Tapestry, Availity, Plexis), the guide says each of these sits on a SQL database. Claude asks for a read connection and begins with the platform's known claim and line tables, for example `claim`/`claimdetail` in QNXT. A web search for "<product> data dictionary claims tables" fills in names the user lacks.

**If it is an internal API**, Claude requests the endpoint, its authentication and one example request, then writes `ingest/<payer>/fetch.js` to page through results into ndjson (one JSON record per line), which is handled as a flat file.